An IT administrator at a furniture retailer keeps an inventory of everything staff add to Claude. The warehouse team has asked for shipping help, and he needs the exact names of what would be added so that he can record them.

The Shippo connector for Claude, which brings Shippo's multi-carrier shipping software to Claude, provides four tools:

- `shippo_list_tools`
- `shippo_describe_tool`
- `shippo_read_execute_tool`
- `shippo_write_execute_tool`

The count is four even though the connector covers many tasks, including comparing real-time rates, buying or refunding labels, validating addresses, tracking packages, scheduling pickups and running batch shipments. For the administrator's records, the last two entries carry a practical distinction. Read and write are separate tools in the Shippo connector, so state-changing actions can require approval. Each tool name begins with the prefix `shippo_`.